**Issued a server certificate but haven't deployed it yet?**

Hold the deployment until the issuer is active on the Claude Enterprise MCP tunnel. A server certificate whose issuer isn't active on the tunnel causes requests to fail. The task that comes first is adding your certificate authority (CA). Line up an Owner and a machine with OpenSSL 3, and make sure `ca.crt` comes from a CA that is dedicated to this tunnel and satisfies the CA certificate requirements.